**A terminal test that seems to ignore the parent trace**

Before wiring Claude into a build pipeline, Ewan tries things by hand. He exports his pipeline's trace identifier as `TRACEPARENT`, opens an interactive Claude Code session in the terminal and types a prompt. His tracing backend shows nothing linked to the pipeline's trace, and he concludes that his value is malformed.

The value may be fine, because this test cannot succeed. `TRACEPARENT` is the W3C trace context variable that names a parent span, and interactive Claude Code CLI sessions ignore an inbound one entirely. Only two kinds of run honor it: Claude Agent SDK runs and `claude -p` runs.

Ewan should repeat the test with `claude -p` or through the SDK's `query()`, with OpenTelemetry trace export enabled by `CLAUDE_CODE_ENABLE_TELEMETRY=1`, `OTEL_TRACES_EXPORTER=otlp` and `CLAUDE_CODE_ENHANCED_TELEMETRY_BETA=1`. Tracing is in beta.